A reviewer is reading a pull request that adds a style check to the Anthropic SDK for Java. The author put the new check at the very bottom of two lists, and the reviewer is unsure whether position matters.

It does. In the anthropics/anthropic-sdk-java repository, a new rule in `anthropic-java-detekt-rules`, the module of custom detekt rules for the SDK's house style, is registered in `AnthropicRuleSetProvider.kt` in alphabetical order. It also gets a default entry of `active: true` in `src/main/resources/config/config.yml`, and that entry is placed alphabetically too. Unless the rule's name happens to sort last, the reviewer should ask the author to move both additions into their alphabetical places. These are steps two and three of five for adding a rule; they follow writing the rule class and come before enabling it in `config/detekt/detekt.yml` and adding a test.